**On-call Bundle + Claude Tag read-only mode: what's locked and what isn't?**

The designation is locked. While read-only mode is on, claude.ai and Slack refuse turning a Bundle into the on-call Bundle, and they refuse turning it back into a normal one, even for an organization owner.

Its attachments aren't locked. People can still attach, detach, and delete the on-call Bundle wherever it's attached, and the same goes for a channel's own Bundle. The stricter attachment rules apply only to other Bundles. Because Claude Tag Bundles give Claude access, these allowed actions can affect what Claude can use in a channel. The Claude Tag API is a beta feature limited to Claude Enterprise organizations.